A platform engineer is deciding whether to move her company's coding agents to a newer model release and wants a customer's measurement of the gain. Anthropic's case study of the global trading firm Jane Street has one. On Jane Street's internal agentic coding evaluation, Claude Fable 5.1 improved on Claude Fable 5's score by 32%. The figure belongs to that specific test, which Jane Street built as a harder replacement after models outgrew its earlier evaluations. Those earlier evaluations graded an agent's work on quality, accuracy and trustworthiness against work the firm's engineers had already done. The 32% compares the two versions' scores on Jane Street's own evaluation.